**New to Claude Code: can `/init` ask me what I want before it writes files?**

*I'd like to choose what gets created for my repo, maybe some skills and hooks as well.*

It can. Launch Claude Code with the environment variable `CLAUDE_CODE_NEW_INIT` set to `1`, and the `/init` command runs an interactive setup flow. On macOS, Linux or WSL:

```bash
export CLAUDE_CODE_NEW_INIT=1
claude
```

Then type `/init` in the session. The questions come first: the flow asks which files to generate, with CLAUDE.md, skills and hooks among the choices. After that it explores the codebase and writes the files. A variable exported in the shell lasts for that terminal session, so add the `export` line to your shell profile if you want this every time.